Build logs stop after roughly ten kilobytes in a DevOps team's viewer for Claude Code sessions, well before the line with the actual failure. The Compliance API's local session messages endpoint (Claude Enterprise only, for sessions on users' machines) caps tool blocks at 10,000 bytes by default. `tool_result_max_bytes` controls tool results such as these logs, and `tool_use_input_max_bytes` controls tool call inputs.

Passing `-1` requests the server maximum, about 1 MiB for each string:

```bash
curl --fail-with-body -sS \
  "https://api.anthropic.com/v1/compliance/apps/sessions/local/clls_01HxKpLmNoPqRsTuVwXyZaBc/messages?tool_result_max_bytes=-1" \
  -H "x-api-key: $ANTHROPIC_COMPLIANCE_ACCESS_KEY" \
  -H "anthropic-version: 2026-10-21"
```

A very large number gains nothing over `-1`, since values above the maximum are clamped to it. Zero does not mean "unlimited" here: `0` comes back as 400 Bad Request. The key needs the `read:compliance_user_data` scope.